`anthropic::platforms::vertex` connects the Anthropic Rust SDK (beta) to Claude Models on Google Cloud in the Google managed offering. The module needs the `vertex` Cargo feature, which `cargo add anthropic --features vertex` turns on. It has its own client builder, on which you set a region and a project:

```rust
use anthropic::platforms::vertex;

#[tokio::main]
async fn main() -> anthropic::Result<()> {
    let client = vertex::ClientBuilder::from_env()
        .region("global")
        .project("my-project")
        .build()?;
    Ok(())
}
```

The Anthropic managed offering on Google Cloud uses a different feature, `google-cloud`.